A provisioning script that manages workspaces on Claude Platform on AWS needs a different IAM action for each call it makes. Creating a workspace with `POST /v1/organizations/workspaces` takes `CreateWorkspace`, and listing workspaces with `GET` on that same path takes the account-scoped `ListWorkspaces`. Reading one workspace with `GET /v1/organizations/workspaces/{id}` takes `GetWorkspace`, while changing it with a `POST` to that path takes `UpdateWorkspace`. Archiving it through `POST /v1/organizations/workspaces/{id}/archive` takes `ArchiveWorkspace`. In a policy, every one of these names carries the `aws-external-anthropic` prefix.